**What `ant apply --prune` does by resource kind**

`ant apply --prune` (`ant` CLI 1.30.0 or later) removes a Claude API resource after its file is gone. Removal means archiving, except for a skill, which is deleted. Without the flag, a missing file draws only a warning and the resource stays. A rename looks like one deleted file plus one new file, so it creates a new resource while the old one persists until you prune.

```bash
ant apply --prune
```